In vitro and clinical assessments are the decisive ones for the immunogenicity risk of a designed miniprotein binder. Only part of that risk can be computed: predicted T-cell epitope content and aggregation. Impurities, route, target biology and pre-existing antibodies cannot be computed. This split is stated among the developability caveats in `references/honest-limits.md`, a file of the binder-gauntlet skill in Anthropic's life-sciences GitHub repository.